**Telling an interim JSON response from the final one**

An application that stores the first JSON response it receives as the finished result can be wrong when tool calls are still in progress. Async tools in the Claude Messages API allow Claude's turn to close before a call completes. Guard against this by consulting the application's own record of unfinished calls, or by adding a completion field to the schema. With either safeguard, structured outputs and async tools can be combined.